**Getting MCP Apps to render on a network-hosted MCP Inspector**

Two things can stop MCP Apps from rendering once the MCP Inspector is reached beyond loopback. One is browsing at a bare IPv6 literal: CSP (Content Security Policy) does not accept a bracketed IPv6 literal as a host-source, so switch to a hostname or an IPv4 address. The other is forwarding only the web port. The Apps sandbox listens separately and must be reachable as well, on `6275` unless changed with `MCP_SANDBOX_PORT`.